`You've hit your team's shared budget` is a Claude Code spend limit message about a pooled budget that an admin assigned to a group you belong to. It does not say which group. The rest of the message tells you to ask your admin for an increase:

```text
You've hit your team's shared budget · ask your admin to raise it at https://claude.ai/admin-settings/usage
```